**Briefing for Safety and Device Teams: Arca Life Sciences**

**Subject.** Arca Life Sciences is a Claude marketplace plugin, listed as Arca FDA, Trials & PubMed, that searches public regulatory, clinical and scientific records.

**Who it is for.** The listing addresses quality assurance, regulatory affairs, regulatory intelligence and medical affairs, along with medical research and drug development. It names pharma, biotech and the life sciences as its fields.

**Safety coverage.** For drug safety and pharmacovigilance, the plugin handles adverse events, with FAERS, VAERS and MAUDE named, and it includes vaccine adverse events. Recalls of drugs and of devices are in scope, and so is post-market surveillance.

**Device coverage.** Teams working on medical devices can search the 510(k) database and look into PMA, which stands for premarket approval. Predicate devices and substantial equivalence are covered topics. The device area also lists GUDID, UDI, AI-enabled devices, EU MDR and IVDR.

**How to read the results.** Three properties of the search shape any conclusion drawn from it. First, access is read-only. Second, the search runs over records that Arca mirrors, which by the listing's own statement is not complete coverage of every database, so a count of adverse events or recalls found through the plugin should not be assumed to be the full total. Third, the available filters vary by source, meaning that two searches may not be narrowed in the same way. The plugin reports missing metadata.